A community organiser plans to hand one Anthropic API key to a room of strangers for an agent-building evening. She has noticed that each participant's resources get a personal label and asks whether that protects them from one another.

It does not. The app in Anthropic's "Ship Your First Managed Agent" workshop puts each user's handle in the names of their agents, environments, skills and memory stores, but the README is direct about the limit: "A shared key is still a shared key. Anyone holding it can read or delete anything it can reach."

The README gives organisers three precautions. She should create the key in a workspace used only for the workshop, set a spend limit, and delete the key afterwards.